**Why one generic prompt gives mediocre video scripts**

Suppose one user of a Claude-powered video script generator types "surfing" and another types "programming". The surfing video needs entertainment: trendy language and engaging hooks, with technical definitions left out. The programming video needs teaching: structured explanations, examples and clear definitions. If the tool sends both topics through the same generic prompt, the output is mediocre and fits neither subject's natural style. The fix is to classify each topic first and pass it to processing made for its type, a pattern known as a routing workflow.